Browsing the settings of the organization that employees use, a new admin at a Claude-powered recipe app company spots a healthcare-related option. It looks like something to try out and revert later.

The option is HIPAA readiness, and there is no reverting it: after it is turned on, it can't be turned off. It also removes the organization's eligibility for Enterprise Frontier Safeguards (EFS), the beta feature that this company offers its customers and plans to extend to staff.

The employees' organization is what EFS calls the internal organization, a separate organization for staff use of Claude that can get EFS under the same terms as the customer-facing one. For that plan to work, HIPAA readiness has to stay off there. The admin should leave the option untouched and tell the organization's other admins that enabling it would shut this organization out of EFS.